Marisol runs a small catering business and chats with Claude about her week. Whenever she types "Show my open tasks", her task tracker's clickable board appears in the conversation, and she would rather it didn't.

The board comes from an interactive connector, which is a connector that displays a connected service's own app inside a Claude conversation. To keep that app out of her chats, Marisol sets the tool that opens it to **Blocked** in the connector's tool permissions.

Blocking has a cost she should expect. Claude can't use a blocked tool at all, so "Show my open tasks", the request that used to bring up the board, may now get no answer. The block covers only that tool, and the task tracker connector's other tools keep working.